# Code review: making the `code-reviewer` plugin mandatory

**Change under review:** a plugin for Claude Desktop on 3P, deployed through the system-wide `org-plugins/` directory. The author wants every user to have it and keep it. The submitted `.claude-plugin/plugin.json` manifest:

```json
{
  "name": "code-reviewer",
  "version": "1.0.0",
  "description": "Internal code review assistant"
}
```

**Comment 1 (blocking): nothing here installs the plugin.** Automatic installation for all users is switched on by the `installationPreference` field in this manifest, and the field is missing. Without it, users have to install the plugin themselves. A manifest that makes the plugin mandatory reads:

```json
{
  "name": "code-reviewer",
  "version": "1.0.0",
  "description": "Internal code review assistant",
  "installationPreference": "required"
}
```

**Comment 2 (please confirm): what `"required"` does to users.** With this value, Claude Desktop installs the plugin automatically and hides **Uninstall**. If someone's copy is removed, it comes back at the next sync, which occurs at launch or when a session starts. Check that the team intends to take away the opt-out.

**Comment 3 (suggestion): the folder has no `version.json`.** That file sits at the top of the plugin's folder and holds the version string that triggers updates. When it is absent, Claude Desktop relies on the folder's modification time instead. An explicit file lets you signal each release by editing a string:

```json
{"version": "1.0.0"}
```